**Picking a 5.2 model after passing the Cyber Verification Program**

An organization verified through the Cyber Verification Program, or through another of Anthropic's verification programs, may want the release intended for verified organizations. That release matches Claude Fable 5.2 in capabilities and is not available to organizations without verification. Model IDs in the codebase should stay as they are until the organization has confirmed that it has access. The model is Claude Mythos 5.2, with the ID `claude-mythos-5-2`.